**Where a model block stops**

Grace leads developer tooling at a robotics startup. After she turned off Opus models for the company's Claude Desktop on third-party (3P) deployment, she saw an engineer still using one from the command line and assumed the setting was broken.

The setting works, but its reach is limited. `deniedModels`, the list that turns off single Claude models in Claude Desktop 20.10192.0 or later, removes them from the picker and stops chats, tasks, and Code sessions from starting on them. It doesn't cover the following:

* The Claude add-in for Microsoft 365
* Claude Code in a terminal
* Subagents on an SSH host where a launcher starts Claude Code

The engineer was running Claude Code in a terminal, the second case. Grace should not treat `deniedModels` as a block for any of these three.